**Questions and answers: finding a tool name in the Tableau plugin for Claude**

*Which tools have "image" in the name?*
Two tools in the Tableau plugin on the Claude marketplace do: `get-view-image` and `get-custom-view-image`. Each has a matching data tool, `get-view-data` and `get-custom-view-data`. The view family is completed by `list-views` and `get-view`, and the custom view family by `list-custom-views`.

*Is there a tool for querying a data source?*
Yes, it is called `query-datasource`. It belongs to a set of four data source tools, alongside `list-datasources`, `get-datasource-metadata` and `delete-datasource`.

*What does the plugin include for Pulse metrics?*
It includes three listing tools. One is `list-all-pulse-metric-definitions`. The other two name an identifier after the word `from`: `list-pulse-metric-definitions-from-definition-ids` and `list-pulse-metrics-from-metric-definition-id`.

*Are users, projects and jobs represented?*
Each has a single tool, and in every case it is a list tool. The names are `list-users`, `list-projects` and `list-jobs`.

*Does any tool mention authentication tokens?*
One does. The plugin's tool list includes `get-oauth-token`.

*Do views and data sources share the same verbs?*
They share `list` and `get`. Data sources also have tools that begin with `query` and `delete`, whereas all seven view and custom view tools begin with either `list` or `get`. Two of those seven are list tools, and the other five are get tools.